One page of the legacy Claude Enterprise report `GET /v1/organizations/analytics/usage_report` holds up to 31 daily buckets, 168 hourly buckets or 256 one-minute buckets of token usage. Without a requested page size, the counts are 7 daily, 24 hourly and 60 one-minute buckets. The page size comes from `limit`, which must be at least 1. The choice of day, hour or minute comes from `bucket_width`, whose values are `1d`, `1h` and `1m`, and a request that omits it gets `1d`.

```http
GET /v1/organizations/analytics/usage_report?starting_at=2026-03-01T00:00:00Z&bucket_width=1d&limit=31
```